**Can organization-level settings or tool types stop message threads from working?**

Yes. Message threads, the Messages API beta enabled with `message-threads-2026-08-12`, aren't supported for an organization that has HIPAA readiness enabled, or for one with Inference hooks turned on. In a `thread_unsupported_request` error, these conditions correspond to the `error.details.unsupported` values `hipaa` and `inference_hooks`. Such organizations send the full conversation without `thread`.

Async tools are a partial case, unsupported only in some situations. A continue request (one that sends just the new messages and the previous response `id`) can return a 404 error if it contains a `tool_result` block with `status: "running"`, or a later block for such a call.